Life scientists who want to delegate an entire workflow to an AI also need a way to test whether the output deserves trust. Some want answers that display their code, assumptions and sources so that checking is possible, or help with analyzing sensitive data while the data itself stays unshared. All three are taught in Claude Academy's beta course AI Fluency for Scientists.